Every Friday, an identity engineer at a shipping company copies team names and members out of the Claude admin screens into a spreadsheet, then compares them by eye with the company's own staff directory. She wants a job that does the comparison.

The directory endpoints of the Compliance API give her the raw data. They expose a Claude Enterprise organization's linked organizations, the users in each one, the roles defined on each, and its groups with their members. Groups may be role-based access control (RBAC) groups or groups provisioned through SCIM (System for Cross-domain Identity Management). Reconciling group membership against an external system of record is one intended use. Seeding eDiscovery user lists and building reporting dashboards are two others.

Her job authenticates with a Compliance Access Key. Because it reads group members and users, the key needs `read:compliance_user_data` as well as `read:compliance_org_data`.